Priya runs a small travel agency and spends her mornings clicking through websites. She uses Claude for writing and planning, and she wonders whether it could work inside an actual browser, perhaps even the Chrome she already has on her computer.

The Claude plugin marketplace lists a plugin for this called Browser Use, at claude.com/marketplace/plugins/browser-use. Its listing opens with the words "Give Claude a real browser — your Chrome or a Browser Use Cloud browser."

That leaves Priya two options. Claude can work in her own Chrome, or it can work in a Browser Use Cloud browser instead. Either way, the plugin supplies the real browser that Claude uses. To get started, she goes to the Browser Use page in the marketplace, where the plugin is offered for installation.